**Thread ID or session ID: which attribute to group by**

*Claude Managed Agents spans seem to have two ID-like attributes. Which do I put in my group-by?*

That depends on how much you want to see. Among the OpenTelemetry attributes on session spans, `gen_ai.conversation.id` holds the session thread ID, so grouping by it isolates one thread. Order that group by start time and it reads as the thread's transcript.

`anthropic.session.id` is the wider one. Grouping by it collects the entire session, every thread included, even when the spans sit in different traces.

In practice, start with `anthropic.session.id` to get everything a session did, then narrow to one `gen_ai.conversation.id` value to follow a single thread from start to finish.